During code review, a junior engineer at an online course company sees dozens of colon-separated permission strings in a Zoom app and wants a way to read them without memorizing each one.

The granular scopes reference in the Zoom plugin, part of Anthropic's knowledge-work-plugins repository, shows that these OAuth permission strings have a regular shape. Zoom webinar scopes follow the pattern `webinar:<action>:<resource>`, and the action is one of `read`, `write`, `update` or `delete`. Most webinar endpoints list three variants: the base scope, the same string with `:admin` appended, and the same string with `:master` appended. "Get a webinar" shows all three:

```
webinar:read:webinar
webinar:read:webinar:admin
webinar:read:webinar:master
```

The three-variant layout holds for most endpoints and not all of them. "Get a webinar's archive token for local archiving" lists only `webinar:read:local_archiving_token:admin`, so the engineer checks each endpoint's rows.